Claude says the worksheet is ready, yet a language school's lesson-prep app has nothing to give the teacher. The developer has been prompting Claude to paste the document's contents into its reply.

The app makes worksheets with Agent Skills, such as Anthropic's `docx` and `pdf` Skills, which create files during code execution. Any document a Skill creates, whether Excel, PowerPoint, PDF or Word, must be downloaded through the Files API. The Claude Messages API response identifies each created file by a `file_id`, located inside the code-execution tool result blocks.

The app should collect those IDs and fetch the content for each one. In the Python SDK:

```python
file_content = client.files.download(file_id=file_id)
file_content.write_to_file("worksheet.docx")
```

The downloaded file can be saved locally, as shown, or processed however the app needs.